**Splitting token counts between two attempts**

An agency bills clients for an ad copy generator by model and token count. Some responses to `claude-opus-5-5` requests now report a different model, and the invoicing script can't tell which tokens belong to which.

Those requests used server-side fallback, the Messages API beta (`server-side-fallback-2026-07-01`) that retries a refusal on another model. When the fallback model answers, the top-level `model` field holds its ID. `usage.iterations` lists the requested model's attempt as type `message` and the fallback attempt as type `fallback_message`:

```json
[
  { "type": "message", "model": "claude-opus-5-5",
    "input_tokens": 535, "output_tokens": 0,
    "cache_read_input_tokens": 0, "cache_creation_input_tokens": 0 },
  { "type": "fallback_message", "model": "FALLBACK_MODEL_ID",
    "input_tokens": 412, "output_tokens": 264,
    "cache_read_input_tokens": 0, "cache_creation_input_tokens": 0 }
]
```

`FALLBACK_MODEL_ID` stands for the fallback model's ID. Every entry carries its own model and four token counts, and each attempt is billed at its own model's prices.